**`disconnect()`, `connect()`, and `interrupt()` on `ClaudeSDKClient`**

In a continuous conversation built with the Python Agent SDK, these `ClaudeSDKClient` methods control the session. Calling `disconnect()` and then `connect()` on the same client begins a fresh session with the previous context cleared. Calling `interrupt()` stops the current task. A chat loop can tie them to typed commands:

```python
if user_input.lower() == "interrupt":
    await client.interrupt()
elif user_input.lower() == "new":
    await client.disconnect()
    await client.connect()
```